Noor coordinates operations for an events company. She would like to set up an AI helper by describing it in a few sentences, and she would also like one that can use a computer to do its work. She asks whether Lindy offers either.

Lindy, the AI-powered automation platform, launched two features powered by Claude that match her wishes, according to Anthropic's case study. Agent Builder creates agents from simple prompts, a prompt being a written instruction to the AI. Autopilot is a native computer use capability. For Noor, Agent Builder answers the first wish and Autopilot the second. The case study says the two tools let customers create capable agents quickly and easily.